**Q: I'm skimming what the Eddie AI plugin for Claude can layer onto an edit. Which of its tools start with "add_"?**

Seven of the tools in the Eddie AI plugin's Claude marketplace listing have names that begin with `add_`:

- `add_break`
- `add_brolls`
- `add_captions`
- `add_comment`
- `add_graphic`
- `add_music_track`
- `add_watermark`

Their names refer to breaks, B-roll (supporting cutaway footage), captions, comments, graphics, music tracks and watermarks. The listing presents them by name only. Captions also come up in one of the listing's example requests to Claude, "Cut a vertical version with captions." Eddie AI is the plugin in which Claude reads transcripts and checks shots while Eddie builds the edit.